A logistics company's dispatch service routes all outbound traffic through an in-house networking library, and its Java developer wants calls to Claude to travel the same way, with no OkHttp in the build. The Anthropic Java SDK allows a completely custom HTTP client. Its core logic lives in the `anthropic-java-core` artifact, which does not depend on OkHttp and whose client classes can work with any HTTP client.

The swap takes three steps:

1. Remove the `anthropic-java` dependency and declare `anthropic-java-core` in its place.
2. Write a class that implements the SDK's `HttpClient` interface. Here, that class would wrap the in-house library.
3. Construct `AnthropicClientImpl` for synchronous calls, or `AnthropicClientAsyncImpl` for asynchronous calls, using the new class.

Because plain `anthropic-java` also brings in `anthropic-java-client-okhttp`, depending on the core artifact alone keeps that unneeded dependency out.